A sales lead at a small packaging distributor wants to see at a glance which reps are hitting their numbers, without scanning columns to work it out.

The default report page of the report-builder skill, part of Anthropic's Small Business plugin, is a visual artifact: an HTML page in the house style. The three findings open the page in their own panel. Each headline metric appears as a stat tile, with its comparison as the context line. Grouped rows, such as results by location, product or rep, form a table with right-aligned tabular-nums. Sources marked "n/a" are gathered in one quiet footer line.

For the sales lead, the status pills matter most. Any metric measured versus target carries one: good when on target, warn when slipping, and critical when missed.